**Q: My logs show Claude calling my connector's token endpoint before the token has even expired. I thought it would refresh only after a request failed. Is this a bug?**

That's expected. Claude refreshes OAuth tokens for a remote MCP server in two ways. It refreshes reactively when it gets a `401` response, which is the case you had in mind. It also refreshes proactively, up to five minutes before the expiry it has stored for the token, and that explains the early calls in your logs.

Your token endpoint handles both Claude's initial code exchange and every later refresh, so plan for both kinds of request there. Claude sends each of them as `application/x-www-form-urlencoded`, and it waits up to 30 seconds for a refresh response.